**Our working script adds an AWS key to Claude Platform as a customer-managed key. A second team uses Google Cloud KMS. What do they edit besides the ARN? Does `geo` change?**

They swap `provider_config` and leave the rest of the call's shape alone. In the Python SDK, the standard Admin API calls that add a customer-managed encryption key (CMEK) from AWS, Google Cloud, or Azure each pass a `display_name` of your choosing and `geo="us"`. For the Google Cloud team, the result is:

```python
external_key = client.organization.external_keys.create(
    display_name="<friendly-name>",
    geo="us",
    provider_config={
        "type": "gcp",
        "key_name": "projects/<your-project-id>/locations/<region>/keyRings/<your-keyring-name>/cryptoKeys/<your-key-name>",
    },
)
```

Here `client` is `anthropic.Anthropic()`, and `key_name` is the full key resource name.